The retry policy for Claude Managed Agents webhooks (beta) allows at most three delivery attempts in total for each combination of endpoint and event. A webhook is an HTTP notification that Anthropic sends to your server when a major state change happens. After a failed attempt, Anthropic waits using jittered exponential backoff, with delays that fall between 5 and 120 seconds. All attempts carry an identical `event.id`. The policy has one exception: a response that triggers auto-disable of the endpoint, such as a `3xx` redirect, gets no retry at all.